**Q: I assume a project-planning tool like the scientific-problem-selection skill in Anthropic's Bio-Research plugin will steer me toward the safest possible project. Correct?**

A: No. Under what it calls the "Risk Paradox," the skill's advice is "Don't avoid risk—befriend it," because it holds that a project with no risk amounts to incremental work. There is a limit on the other side, though. A project that needs multiple miracles to succeed should be avoided or refined. The balance the skill aims for is risk that is understood, quantified and manageable, and its Skill 2, Risk Assessment, is the step for identifying and managing project risks.